**So once I give the job-post-builder skill a salary range, it treats the number as cleared and says nothing more about it?**

Not quite. The role intake of the job-post-builder skill, in Anthropic's Small Business plugin, asks for the salary band if you have one, and it also tells Claude to flag that the compensation range needs HR or legal sign-off. Supplying the figure does not remove that flag. The plugin as a whole carries a related notice: it assists with small business workflows but does not provide financial, tax, legal or HR advice, and you should review its outputs before use, along with a qualified professional where appropriate.